Kwame, a personal trainer, captioned an exercise explainer with one word flashing at a time, and he now thinks the instructions would read better in short phrases.

The setting he needs is the `--words-per-line` flag of `quickdesign video subtitle` in the QuickDesign CLI. A value of 1 gives single-word, TikTok-style captions, 3 gives a phrase, and 8 to 12 gives a full sentence. Because explicit flags override individual fields of a style preset, he can keep the `tiktok` look and change only the grouping:

```bash
quickdesign video subtitle ./final.mp4 \
  --style tiktok \
  --words-per-line 3 \
  -o ./final-custom.mp4 --wait
```

The quickdesign skill in the anthropics/claude-plugins-community repository warns against one combination: `--words-per-line 1` with the `minimal` style, because single-word captions are a `tiktok` style choice and defeat the purpose of `minimal`.